**Q: I want to give a member $500 a month when I approve their request through the Claude API. I assume the body is just `{"amount": 500, "period": "monthly"}`?**

That body is wrong in two ways. On the beta Approve Spend Limit Increase Request endpoint, `amount` is a string rather than a JSON number, and it counts minor currency units rather than whole dollars. For an organization billed in USD, the minor unit is the cent, so $500.00 is written `"50000"`:

```json
{
  "amount": "50000",
  "period": "monthly"
}
```

The string must be a non-negative integer in decimal form. This body writes a monthly per-user limit of $500.00 for the requester. If `period` is omitted, it defaults to the period the member was blocked on.